**Q: We haven't written a supervisor guide for our practice area yet. I assume the legal-clinic draft skill will just write the whole document for students in that case?**

No. Without a guide, the draft skill in Anthropic's legal-clinic plugin (claude-for-legal repository) falls back to the `guide` posture, in which Claude supplies structure and a checklist and asks the student to draft each section.

The skill runs a pedagogy check by reading the `pedagogy_posture` setting in the supervisor guide for the practice area:

```
~/.claude/plugins/config/claude-for-legal/legal-clinic/guides/<practice-area>.md
```

The setting can be `guide`, `assist` or `teach`. Claude is told to use `guide` in two cases: when no guide file exists, and when the file exists but sets no posture.